The string `get_weather` in the Claude Messages API tool call below, a `tool_use` block, came from the developer's own request:

```json
{"type": "tool_use", "id": "toolu_abc123", "name": "get_weather", "input": {"location": "Paris"}}
```

The request had given the tool that `name`, explained its purpose in a `description` ("Get current weather for a location") and declared its arguments in an `input_schema`. Those three fields form one entry in the request's top-level `tools` array.